**Q: Converting a rigid report template in an Agent Skill to a looser one. Do I need new headings?**

You can keep them. In Anthropic's two example report templates, both versions use `# [Analysis Title]`, Executive summary, Key findings and Recommendations. What differs is the text under each heading. The strict version prescribes a one-paragraph overview, three findings with supporting data, and a numbered list of specific actionable recommendations. The flexible version swaps in open placeholders and adds a closing permission:

````markdown
Here is a sensible default format, but use your best judgment based on the analysis:

```markdown
# [Analysis Title]

## Executive summary
[Overview]

## Key findings
[Adapt sections based on what you discover]

## Recommendations
[Tailor to the specific context]
```

Adjust sections as needed for the specific analysis type.
````

The opening line shown replaces "ALWAYS use this exact template structure."